To learn while running whether raw recording is available, a bot on Zoom's Meeting SDK for Linux asks the recording controller. A null controller counts as unavailable, and so does any result from `CanStartRawRecording()` other than `SDKERR_SUCCESS`. The partner-built Zoom plugin in anthropics/knowledge-work-plugins wraps both checks in one function, which its Linux scenarios guide names `test_raw_recording`:

```cpp
bool test_raw_recording() {
    auto* ctrl = meeting_service->GetMeetingRecordingController();
    return ctrl && ctrl->CanStartRawRecording() == SDKERR_SUCCESS;
}
```